Some turns leave a tool-using agent nothing sound to build on. In one case the turn is refused, possibly in the middle of a tool call's input. In another, the output never conforms to the schema. A TypeScript program streaming Claude through `client.beta.messages.toolRunner` (beta) should exit its loop in either case rather than let the runner proceed. After awaiting `finalMessage()` for the turn, these endings show up as the `stop_reason` values `refusal` and `schema_enforcement_failed`.